`VIDEO_SDK_TOKEN` is described in the macOS Video SDK reference of the partner-built Zoom plugin as a runtime-only value that is "server-generated and short-lived". It stands apart from the reference's table of five environment variables, under the heading "Runtime-only values". The Zoom plugin is a Claude plugin for planning, building and debugging Zoom integrations, and it lives in the GitHub repository anthropics/knowledge-work-plugins.